**If we switch from the Claude API to the Anthropic managed offering on Google Cloud, how many models do we lose for customer EFS?**

None. For Enterprise Frontier Safeguards (EFS) on customer traffic, the Claude API and Claude Models on Google Cloud (Anthropic managed) share one list of 16 models:

- Three Fable: Claude Fable 5.2, 5.1 and 5
- Seven Opus: Claude Opus 5.6, 5.5, 5, 4.8, 4.7, 4.6 and 4.5
- Four Sonnet: Claude Sonnet 5.6, 5.5, 5 and 4.6
- Two Haiku: Claude Haiku 5.5 and 4.5

All 16 are in beta on the Messages API. EFS lets eligible customers use these models with their safety data in a bucket that you or they hold. The Google managed offering is a separate case and lists only the three Fable models.